**Q: How do I close the "Claude may stop connecting to some older servers" banner in Claude Desktop? I got rid of it once and now it's back.**

Closing it takes one or two clicks. If the notice's **Details** window is open, click **Done** first. Then click the **X** on the notice at the top of the app. Seeing it again isn't a sign of a new problem, because the notice can return, for example after an app update. It is an advance warning of a security change for Claude for Government and Claude Desktop on third-party (3P), and it shows even when none of your servers is affected. Dismiss it the same way each time it reappears.